# Troubleshooting: no new objects in an EFS S3 bucket, IAM roles intact

**Applies to:** Enterprise Frontier Safeguards (EFS, beta) on Claude Platform, with customer-owned storage on Amazon S3. This is the arrangement in which Anthropic writes a workspace's Sealed Safety Data to your bucket.

**Symptom:** You are sending requests, but nothing new appears under `slab/` or `safeguards-data/slab/`. The bucket's status may still look fine and no email may have arrived. Neither is proof of health.

**First, check timing.** If the storage destination was selected for the workspace only a few hours ago and those prefixes have never received anything, the change might simply not be in effect yet.

**Cause 1: the bucket's KMS key was disabled.** Writes to the bucket and reads from it start to fail. Enable the key again.

**Cause 2: the KMS key is scheduled for deletion.** The repair has two parts, in order:

1. Cancel the deletion before the waiting period ends. That period was chosen when the deletion was scheduled and runs from 7 to 30 days.
2. Enable the key. AWS leaves it disabled after the cancellation, so step 1 alone doesn't fix the bucket.

If the waiting period runs out, AWS KMS deletes the key, and whatever it encrypted becomes unreadable to everyone.

**Cause 3: an AWS organization policy now excludes Anthropic.** Add Anthropic's AWS account to that policy.

**Prevention:** Leave the KMS key enabled, with no deletion scheduled, for the whole time you keep the bucket. That includes the period after workspaces have stopped using it.